# Non-text content in tool results

Tools do not always answer in words. In the Anthropic TypeScript SDK, the beta method `client.beta.messages.toolRunner()` executes tools and forwards their results to the model, and what happens to non-text output depends on how it leaves the tool.

**Returned content may include images.** A tool defined with `betaZodTool` has a `run` function, which may be async and may return an array of content blocks. If `result.screenshot` holds base64 PNG data, `run` can end this way:

```typescript
return [
  {
    type: "image",
    source: { type: "base64", data: result.screenshot, media_type: "image/png" }
  }
];
```

**Thrown content may not.** Consider a tool that tests a checkout page and finds an error banner covering the payment button. A capture of the page would tell the model more than a sentence. The Claude API, however, accepts nothing but a string or text blocks in an error result and rejects the rest. The tool therefore delivers the capture with the `return` shown above and doesn't throw.

**Tools from MCP servers may return values that the API can't take.** The beta helper `mcpTools()` converts the tools of a Model Context Protocol (MCP) server for use with `toolRunner()`. Such a tool might respond with a resource link, or with content in a MIME type that the Claude API doesn't support. In that situation `toolRunner()` gives Claude a tool result flagged `is_error: true`, in place of throwing `UnsupportedMCPValueError`, the SDK's error for unsupported MCP values. Claude learns that the call failed from that flagged result.